**Zoom authorization codes are one-time use**

Zoom OAuth authorization codes, the temporary codes an app exchanges for tokens after a user grants access, can be used only once. The token-lifecycle guide in the partner-built Zoom plugin (anthropics/knowledge-work-plugins) pairs that property with firm handling rules: exchange the code immediately upon receiving it, do not cache or store it, and do not delay the token exchange. A code becomes invalid after it has been exchanged.